**Q: For styling chat text in Zoom's Windows Meeting SDK, I've been assuming `start` and `end` are byte offsets into the string. Right?**

No. The start and end arguments to the style methods of `IChatMsgInfoBuilder`, the chat message builder, count character positions rather than byte positions, and they are 0-indexed, so the first character is at position 0. The Windows chat example in the partner-built Zoom plugin (Anthropic's knowledge-work-plugins repository) lists position indexing as a common pitfall. Its hyperlink sample shows the counting, where `linkAttrs` is an `InsertLinkAttrs` value holding the URL:

```cpp
const wchar_t* content = L"Check out this website for more info";
builder->SetContent(content);
// Apply link to "this website" (positions 10-21)
builder->SetInsertLink(linkAttrs, 10, 22);
```

Ten characters come before "this", so the link starts at position 10.